Filling in a resource inventory for a sailing-weather briefing app, an engineer needs the settings of the bucket and key that will store Claude data. The Terraform file for Enterprise Frontier Safeguards (EFS) on Claude Platform creates the S3 bucket with these arguments, where the template version is `2`:

```hcl
force_destroy       = false
object_lock_enabled = false
tags                = { "anthropic-efs-template-version" = local.template_version }
```

The KMS key that encrypts the bucket is defined this way:

```hcl
enable_key_rotation      = true
customer_master_key_spec = "SYMMETRIC_DEFAULT"
deletion_window_in_days  = 30
```

Rotation is thus on, and deletion carries a 30-day window. The key policy has two statements. One gives `kms:*` to the root of the AWS account that owns the bucket. The other lets the S3 service call `kms:GenerateDataKey`, restricted to that account and that bucket, so that it can encrypt inventory reports.